Ibrahim is drawing an architecture diagram and wants to label the part of the world where an agent's model inference runs. When he looks the agent up in Terraform, the field for the region has no value.

An unset field does not mean that no region applies. In the `anthropic_beta_bedrock_agent` data source, which reads a Managed Agents agent on Amazon Bedrock through the Anthropic Terraform provider (public beta), `model.inference_geo` is a String giving the geographic region for model inference. When it is unset, requests fall through to the workspace's default_inference_geo.

```hcl
output "geo" {
  value = data.anthropic_beta_bedrock_agent.mapped.model.inference_geo
}
```

Ibrahim thus has two places to look. If the agent has `inference_geo` set, that value goes on the diagram. If it does not, he needs the default_inference_geo of the workspace, because that setting decides the region for the agent's requests.